**What can Claude do for a fund's treasury desk?**

Anthropic's guide "The AI investment firm" lists four treasury tasks. Claude explains day-over-day margin moves, so the change from one day to the next comes with an account of why it happened. It compares financing terms across brokers. It tracks balances held across banks, brokers, and wallets. It also drafts the daily cash note. The guide groups this treasury work with support for regulatory filings in a single back-office use case about tracking margin and cash.